To confirm that an LP statement agrees with the fund's NAV pack, the LP's capital account can be recomputed from the NAV components, with a flag raised on every line that fails to agree. This tie-out is meant to happen before the statements are distributed. The Statement Auditor plugin in the Claude marketplace provides it through its component called nav-tieout.